**Hi, I'm pretty new to this. I think the token for a Zoom Video SDK session has to be made on my server and not in the browser. Is that correct, and is there anything inside it I should double-check?**

You have it right. The Video SDK runbook in the partner-built Zoom plugin, found in Anthropic's `knowledge-work-plugins` repository, says the JWT (JSON Web Token) must be generated server-side. It names five claims to validate: `app_key`, `role_type`, `tpc`, `iat` and `exp`. The `tpc` claim gets an extra check. It holds the topic, and the runbook says to ensure it matches the topic that clients join with. If your server signs one topic and your client joins with a different one, the token fails that check.